**We have an organization in Claude Console for our API work. Can we use the Plugins API there to reset plugin installation settings?**

No. The Plugins API, including Remove Plugin Installation Setting (`DELETE /v1/organizations/plugins/{plugin_id}/installation_settings/{target}`), is offered to Claude Enterprise organizations only. Claude Platform organizations, the ones managed in Claude Console, don't have access to it. A second exclusion applies as well: organizations with HIPAA readiness enabled can't use the Plugins API either. If you have a Claude Enterprise organization without HIPAA readiness enabled, you can call the endpoint there with an Admin API key that has the `write:plugins` scope, removing an organization-owned Plugin's setting for the whole organization or for one RBAC Group.